**Access request thread: an IP allowlist key for Claude Enterprise**

**Network engineer:** We want our network tooling to handle the IP allowlist, the set of address ranges our Claude Enterprise organization admits. One job audits the list each week. Another removes ranges we no longer use and adds new office addresses. Is that possible?

**Administrator:** Yes, through the Admin API's IP allowlist endpoints, which are in beta. Your systems can read the list and change it. It is the same list shown on the claude.ai settings page, so there is no second copy to reconcile.

**Network engineer:** Can you issue the credential?

**Administrator:** Our primary owner creates it. It's an Enterprise Admin API key, made in claude.ai inside the organization whose list you want to manage. We have two organizations, and a key reaches only the list of the one where it was created, so tell me which lists you need.

**Network engineer:** Both. Which scopes should I ask for?

**Administrator:** A key needs one of three. `read:ip_allowlist` reads the list, which covers the weekly audit. `write:ip_allowlist` reads and replaces it, so the cleanup job needs only that scope. `read:org_audit` also reads the list, along with other organization data, which is more than your audit uses.

**Network engineer:** The allowlist is still off in the second organization. Can the write key enable it?

**Administrator:** No. The API can't turn the allowlist on or off. Someone who manages the allowlist, such as an admin or owner, has to do that in settings.